**The organization's setting for connector tools on Team and Enterprise plans**

The organization's setting on Claude Team and Enterprise plans is one of the settings that decide whether Claude asks before using a connector tool. On these plans, Claude may still ask before using a tool that can make changes, unless an admin allows it. This holds even when the user has set the tool's permission to **Always allow** or has put the conversation's permission mode in **Auto**.